**Review rules that differ by folder in Claude Code**

A team lead named Hana maintains a monorepo in which the billing code and the mobile app follow different review conventions. She has been pasting the right checklist into the prompt by hand each time she asks Claude Code to review a commit on her machine.

The `/code-review` command can pick up those conventions from files named REVIEW.md. Claude Code 2.1.334 (December 1, 2026) added folder-level REVIEW.md support, so local reviews also follow REVIEW.md files in folders above a committed change.

Hana can write the billing conventions in `billing/REVIEW.md` and the mobile ones in `mobile/REVIEW.md`. After she commits a change to `billing/invoices/export.py` and runs `/code-review` locally, the review also follows `billing/REVIEW.md`, because that folder sits above the changed file. The support was described for local reviews of committed changes.